**`BetaSkill`, the return value of Get Skill**

`BetaSkill` is the object that the Claude API's beta Get Skill endpoint (`GET /v1/skills/{skill_id}`) returns. The example 200 response shows seven fields: `id`, `created_at`, `display_name`, `latest_version_id`, `source`, `type` and `updated_at`.

```json
{
  "id": "skill_01JAbcdefghijklmnopqrstuvw",
  "created_at": "2024-10-30T23:58:27.427722Z",
  "display_name": "display_name",
  "latest_version_id": "latest_version_id",
  "source": {
    "type": "custom"
  },
  "type": "skill",
  "updated_at": "2024-10-30T23:58:27.427722Z"
}
```

In this sample, `source` is a nested object and the other six values are strings.